Source attribution in the pia-generation skill, part of Anthropic's claude-for-legal privacy-legal plugin, means every citation in a Privacy Impact Assessment (PIA) is tagged with its origin. Citations retrieved from a legal research connector get `[Westlaw]`, `[regulator site]` or the MCP tool name. Web-search citations get `[web search — verify]`, those recalled from training data get `[model knowledge — verify]`, and user-supplied ones get `[user provided]`. According to the skill, tags containing `verify` signal higher fabrication risk, so those citations should be checked first. Claude is told never to strip or collapse the tags.